**Approval records for risky custom tools**

Approval records behind a risky custom tool should be filled from the approver, never from anything the agent sends. This holds for Claude Managed Agents sessions with async tools (beta, header `managed-agents-2026-04-01`), in which the agent calls tools from scripts. The values the step uses should come from your own records as well. A refund tool, for example, can accept just the refund's ID and look up the payee on its own.